**Download Code Artifact Version Content**

`GET /v1/compliance/apps/code/artifacts/{artifact_id}/versions/{version_id}` is the Claude Compliance API endpoint that streams one version of an Artifact as the response body. The body arrives in chunks, with no `Content-Length` header. Some Artifacts keep content outside their versions' files, such as data saved while people use them and files uploaded separately from a version. The download leaves that content out, and when the response is a ZIP archive, its `files.json` index lists it in neither `files` nor `omitted_files`.

```bash
curl https://api.anthropic.com/v1/compliance/apps/code/artifacts/$ARTIFACT_ID/versions/$VERSION_ID \
    -H 'anthropic-version: 2026-10-21' \
    -H "Authorization: Bearer $ANTHROPIC_COMPLIANCE_API_KEY"
```